Denying both file uploads and skill authoring in the Claude for Office add-in doesn't take two rules, because `action` can hold a list:

```json
{ "effect": "deny", "action": ["file.upload", "skills.authoring"] }
```

That statement sits with any others in a single JSON array. The claude-for-msft-365-install plugin's manifest command, which generates the customized add-in manifest XML, takes the completed array as an additional key, and the key's name is `access_policies`.